`history.md` is the event log that the matter-workspace skill in Anthropic's corporate-legal plugin (claude-for-legal repository) keeps for each matter. It is append-only, and the most recent entry goes at the top. A new matter's log is seeded with one dated entry:

```markdown
## [YYYY-MM-DD] — Matter opened

Intake completed. Slug: `[slug]`. Status: active.
```

Below those lines the seed leaves room for any initial context worth preserving beyond `matter.md`, such as "Opened in response to inbound MSA draft from [counterparty]."